**What Claude Code reads before replacing a marketplace**

An organization can declare a plugin marketplace (a catalog of plugins) in managed settings, and Claude Code then replaces a user's marketplace with the declared one. Ahead of that swap, it has to read the list of installed plugins, kept in `installed_plugins.json`. A failed read blocks the swap and produces this error:

```text
The list of installed plugins (installed_plugins.json) could not be read, so marketplace "<name>", which managed settings declare, cannot be taken back from another source
```